`Support, Feedback, Complaint`, `Order Tracking` and `Refund/Exchange` form the closed list of labels in Anthropic's example ticket routing prompt for Claude. The first is a single combined label, not three separate ones. After the words "The valid intents are:", the prompt gives each label its own `<intent>` tag within an `<intents>` block:

```text
<intents>
<intent>Support, Feedback, Complaint</intent>
<intent>Order Tracking</intent>
<intent>Refund/Exchange</intent>
</intents>
```